Exploring a large codebase takes many file reads, and those reads fill up the context of a Claude Code conversation. To have only the findings come back, hand the exploration to a subagent, for example by writing "use a subagent to investigate how our auth system handles token refresh". The reading then happens in a separate context window belonging to the subagent, and you receive a summary. You can go further and define custom agents, each with tools and prompts of its own.